**Q: I thought GET /v1/files/{file_id} would hand me the file itself. How do I get the actual content with the Anthropic Python SDK?**

That path is for metadata. The content has its own endpoint, and the beta resource `client.beta.files` has a separate method for each. `client.beta.files.download(file_id)` sends GET /v1/files/{file_id}/content and returns a `BinaryAPIResponse`. `client.beta.files.retrieve_metadata(file_id)` sends GET /v1/files/{file_id} and returns a `BetaFileMetadata`, the same type that `upload` returns. Call `download` when you want the file's content and `retrieve_metadata` when you want information about the file. Each method takes only the file's ID.

```python
# client is your Anthropic Python SDK client
content = client.beta.files.download(file_id)            # BinaryAPIResponse
metadata = client.beta.files.retrieve_metadata(file_id)  # BetaFileMetadata
```